New users keep messaging Ingrid, a technical writer, with the same questions about her team's Claude Code plugin: what to set up first, where the secret comes from, and how much access it needs.

The authentication reference in the plugin-dev toolkit's mcp-integration skill says authors should always document token requirements in the README, and it supplies a template for plugins whose MCP (Model Context Protocol) servers use tokens. The template has three parts. "Required Environment Variables" shows what to set before using the plugin:

```bash
export API_TOKEN="your-token-here"
export API_SECRET="your-secret-here"
```

"Obtaining Tokens" gives numbered steps: visit the token page (the placeholder is https://api.example.com/tokens), create a new API token, copy the token and secret, and set the variables. "Token Permissions" lists what the token needs; the example names read access to resources, write access for creating items, and optional delete access for cleanup operations.